Amara, who coordinates volunteers for a food bank, clicks a button in her email assistant and sees nothing happen. She opens her sent folder in another tab to check whether the message really went out.

The email-agent demo in the claude-agent-sdk-demos repository closes that gap in the last step of its action lifecycle. Actions are one-click operations that the chat agent offers as buttons. According to the demo's Actions Specification (v2), once the backend has executed an action, the result appears as a new chat message and the UI updates accordingly. Each TypeScript handler returns an `ActionResult` with a `success` flag and a human-readable `message`, and the backend's `ActionsManager` injects a result message into the chat session. A developer following this design would give Amara the outcome in the same conversation where she clicked.